A support engineer at an events company has been asked to collect diagnostic records from a failing Zoom integration, and he doesn't know the current procedure. The Zoom plugin for Claude, a partner-built plugin in the anthropics/knowledge-work-plugins repository, has an SDK logs and troubleshooting reference that defers to Zoom's official log retrieval guides for the most up-to-date instructions. There is one guide for each SDK (software development kit):

- Video SDK: https://developers.zoom.us/blog/vsdk-log-retrieval-instructions/
- Meeting SDK: https://developers.zoom.us/blog/msdk-log-retrieval-instructions/

He opens the one that matches the SDK his company uses. Those pages may not stay where they are, so the reference adds a note addressed to LLMs and agents: if the log retrieval URLs return 404 or have moved, perform a web search for "zoom sdk log retrieval instructions" to find the current documentation.